**Won't the SDK just retry a `404` on a project for me? And if not, should I wrap all my project tag calls in a retry loop?**

No on both counts. In the Claude Admin API for project tags (beta, header `ce-project-tags-2026-10-09`), a `404` error on a request for one project or one tag key means that the API can't find that project or tag key. The first step is to check the ID.

There is one exception. A project that was created moments ago can return `404` for a short time, and in that case you should send the request again. Your own code has to do this, because the SDK doesn't retry it. Any other `404` error for a project shouldn't be retried, so a blanket retry loop is the wrong design.